**Connecting through an enterprise IdP in the MCP Inspector**

A server in the MCP Inspector web client can be authorized through an enterprise identity provider (IdP), with no interactive login. The IdP is set up in Client Settings, which all servers share, and each server opts in from its own OAuth Settings. Opting in brings up a **Resource AS Client Private Key** field along with a **Resource AS Expected Issuer** to pin. The option that does this is named **Enterprise-managed authorization**.